**Runbook: a block entry stands in the way of a new credential**

*Applies to:* Claude Tag Bundles managed with the Claude Tag API (beta, header `experimental-claude-tag-2026-10-21`, Claude Enterprise organizations only), Python SDK.

*Trigger:* you add a credential (a key or password for a service) for `uploads.example.com` and receive `credential_host_restricted`.

1. **Find the cause.** The error comes back when any Bundle in your organization has a block entry for that host on port 443. A block entry refuses Claude's requests and by default matches every port, so check all Bundles, not only the one receiving the credential. Credentials that already exist for the host are handled differently: they follow the order of precedence, in which a channel's Bundles come before its workspace's and a block wins at the same level.

2. **Work out what removal would open.** Without the block, access rests on the remaining entries, the credentials, and the environment, Claude's sandbox. The environment might allow requests that the block had been stopping, so deletion can widen Claude's access.

3. **Ask the entry's owner.** The API won't check for you. An Enterprise Admin API key with `write:claude_tag` can delete any block entry that isn't read-only, no matter who created it, and can allow hosts too. Keep such keys with few people.

4. **Delete the entry,** passing its `apr_` ID and its Bundle's `capp_` ID (substitute your own):

```python
import anthropic

client = anthropic.Anthropic()

deleted = client.beta.organization.claude_tag.bundles.domains.delete(
    "apr_01Tk7mWb4XcQ9dF2yLs8Vn3e",
    bundle_id="capp_011CZkZjLP1cWxj5EtMmdgbq",
)

print(deleted.bundle_domain_id)
```

5. **Add the credential again** once no Bundle blocks the host on port 443.